**Our MCP tool does its slow work first, asks the user to confirm at the end, and expires `requestState` after 90 seconds. Can I detect Claude's timeout and tune this per chat?**

You can't detect it. With elicitation on Model Context Protocol (MCP) specification version 2026-07-28, where a remote server requests a form answer or link visit during a tool call, the server has no way to tell which time limit a Claude chat conversation applies. It may be a limit per answer, one on the whole call counted from its start, or both.

Change two things. Send the request early in the tool call, since slow work can eat into a whole-call limit. Then extend the expiry, accepting an answer and its `requestState` for at least four minutes after sending the request.